**Returning to plan mode in Claude Code**

Plan mode in Claude Code, reached by cycling with Shift+Tab, is useful after the start of a task as well. The Claude Code team at Anthropic recommends switching back to it the moment something goes sideways. From there the user re-plans the work, which the team prefers to course-correcting Claude mid-stream.